**Q: What does the strongest level of agent identity verification involve in Anthropic's Zero Trust framework?**

The Advanced tier of Anthropic's guide "Zero Trust for AI Agents" calls for hardware-backed identity with attestation. Agent credentials are stored in hardware security modules (HSMs) or trusted platform modules (TPMs). Remote attestation verifies an agent's integrity before access is granted. Sensitive operations use confidential computing enclaves. Advanced is aspirational for most organizations and the baseline for those with high-risk deployments or stringent regulatory requirements. It builds on the Enterprise tier, where each agent holds an X.509 certificate, and on the Foundation tier's unique cryptographic identifiers. Anthropic also increasingly recommends hardware-backed identity as the target state for any production system reachable from the internet.